Renée administers software at a university press. The editorial team is ready for an AI agent now, but she wants production and sales to wait a quarter, and she does not want to toggle settings person by person.

Role-based access controls in Claude Enterprise handle this. An admin organizes users into groups, either manually or via SCIM from the organization's identity provider, the service that holds staff accounts. Each group is then assigned a custom role that defines which Claude capabilities its members can use. Renée would put the editors in one group whose role includes Claude Cowork and leave it off for the others. As adoption grows, she adjusts the roles. Anthropic announced the feature on April 9, 2026, and it is configured from the admin console on Claude Enterprise.